**Setup needed before Claude can repurpose docs I keep in Drive?**

Connect the Google Drive connector in Claude.ai. Connectors are integrations that give Claude access to the tools where your work is stored, and in Claude Academy's content-repurposing workflow the Google Drive connection is the required context step.

Once Drive is connected, Claude can reach both the piece that you want repurposed and your earlier work. The workflow's examples are a document holding the original content and a communication style guide. Claude can study these references so that the new copy for each platform matches your writing style. In your prompt, you can name the place to look, such as a Drive folder called "Social".